The startup script of a car-wash booking assistant crashes while trying to read the first block of Claude's reply. Its job is only to get the long service menu loaded ahead of customers, and the developer now suspects the call failed, or that a hidden answer was paid for.

Nothing failed. The script sends a prompt cache pre-warm request: a Messages API call with `max_tokens: 0` that stores the prompt prefix marked by `cache_control`. Such a call returns immediately and generates nothing, so there is no block to read. An excerpt of the response:

```json
{
  "content": [],
  "stop_reason": "max_tokens"
}
```

The script should inspect `usage` instead, which is fully populated and shows `output_tokens: 0`. Zero output tokens are billed. The call is not always free, though: if the prefix is not already cached, it incurs a cache write charge, the same as any other request.